Is it allowed to walk away from a conversation while a build is still in progress? On the Claude Messages API it is. A cancel button or a server shutdown can interrupt the work, and the API doesn't insist that the open call be closed. Nor does it close the call by itself, since it measures no timeout and learns a call's state only from `messages`. If that history may be reused and the build's true result is out of reach, the developer's code should write a `failed` result. The feature in question is async tools, in which slow calls are first answered as `running`.